To pick a display name for an MCP tool, a client looks at three places in order, as set out in Model Context Protocol specification 2026-07-28. The tool definition's own `title` takes precedence. Without it, the human-readable title among the tool's annotations applies, and `name` serves as the last fallback. The middle option is the optional `title` property of `ToolAnnotations`, a hint whose faithfulness is not guaranteed. Here "User List" wins over "All Users".

```json
{
  "name": "list_users",
  "title": "User List",
  "inputSchema": {
    "type": "object",
    "properties": {}
  },
  "annotations": {
    "title": "All Users"
  }
}
```